**Explainer: why "may use" appears in a Claude Tag API encryption error**

An administrator who adds a plugin to a Bundle through the Claude Tag API (beta, Claude Enterprise only) might be told that the organization "may use" customer-managed encryption keys, or CMEK. A Bundle is the object that holds instructions, repositories, plugins, credentials, and domain entries.

The wording belongs to `cmek_not_ruled_out`, a `400` error. It is hedged because the code spans three situations:

1. The organization uses CMEK.
2. The organization is approved for CMEK.
3. The organization's setup doesn't let Anthropic rule CMEK out.

Receiving the code therefore doesn't prove that CMEK is in use. Its message takes one of two forms, with braces marking the part that varies:

```text
{field}: entries cannot be added through this API for an organization that may use customer-managed encryption keys
```

```text
this API stores no {credential or domain} for an organization that may use customer-managed encryption keys
```

The unhedged counterpart is `cmek_operation_unsupported`, also `400`, which states that the organization does use CMEK. It reads either "{field}: entries cannot be added through this API for an organization that uses customer-managed encryption keys" or "this API stores no {credential or domain} for an organization that uses customer-managed encryption keys".

Whichever code arrives, the refused operations are identical:

| Part of the Bundle | Refused |
| --- | --- |
| Repositories | Adding |
| Plugins | Adding |
| Credentials | Adding and updating |
| Domain entries | Adding and updating |

The next step is also shared: ask the Anthropic account team what the organization can change.